Downloaded file content can go to one of two kinds of destination with the Anthropic Java SDK. For a path on disk, use `Files.copy(response.body(), Paths.get(path), StandardCopyOption.REPLACE_EXISTING)`. For an `OutputStream`, use `transferTo`, as below. Either way the `HttpResponse` is opened in a try-with-resources statement, and the content is read through its `body()` method.

```java
try (HttpResponse response = client.files().download("file_abc123")) {
    response.body().transferTo(outputStream);
} catch (Exception e) {
    throw new RuntimeException(e);
}
```

`outputStream` is whichever `OutputStream` should receive the bytes.